**Setting up the Claude Desktop on 3P environment**

Claude Desktop on 3P, the desktop app that routes inference through a third-party cloud provider, needs several pieces in place. At the provider, admins enable or deploy the models, grant the inference role, and request enough quota for their users. They connect the identity provider (IdP) to the cloud provider, open the required network hosts, and allow the app in endpoint security tools by its signing identity. Budget alerts are set with the provider, and cost attribution goes on before the first user signs in. The configuration is built in the Enterprise Admin Console, or in the app and exported for MDM.